The "ambient agent" is a project that Rakuten Machine Learning Engineer Kenta Naruse was building at the time of Anthropic's case study on Rakuten. It breaks complex tasks into 24 parallel Claude Code sessions, and each session handles different aspects of updating Rakuten's massive monorepo. The case study says this project would typically take over a month to complete manually.